**Token budgets for thinking fail on Claude Opus 5.6**

Code that gives thinking a token budget on Claude Opus 4.6, 4.5 or 4.1 stops working when pointed at Claude Opus 5.6. The Claude API responds with status 400 and this text:

```text
"thinking.type.enabled" is not supported for this model. Use "thinking.type.adaptive" and "output_config.effort" to control thinking behavior.
```

That message traces back to a thinking budget in the Messages API request, written as `thinking: {"type": "enabled", "budget_tokens": N}`, where N is the token count. On Claude Opus 5.6, an effort level takes over the job of the budget.